**Async tools: token accounting for API-added text**

Async tools in the Claude API come with two kinds of added text, counted differently. The short text that the API attaches to running results (`"status": "running"`) and to late results (later `tool_result` blocks for the same call) counts toward input tokens. For a late result, that includes one or two tokens per line of output. The short paragraph that the API might add to the system prompt when the wait tool is in `tools` doesn't count toward input tokens, though it uses some of the context window.